# Questions about overriding the key and host in the ant CLI

**Can I use a different API key for a single command?**
Yes. The `ant` CLI accepts `--api-key-stdin`: pass the flag and pipe the key to the command. The override lasts for that run, so the `ANTHROPIC_API_KEY` value in your environment can stay as it is.

**How do I send requests to another API host?**
Set the environment variable `ANTHROPIC_BASE_URL`, or pass `--base-url`.

**I set `ANTHROPIC_BASE_URL`, so why did my request go elsewhere?**
Check whether the command includes `--profile`, the flag that selects a named stored sign-in. In the latest version of `ant`, when no key or token is piped in, that flag makes requests ignore the variable. The host is then resolved in this order:

1. `--base-url`, if you passed it.
2. The profile's `base_url`.
3. `https://api.anthropic.com`.

**I configured Claude Models on Google Cloud (Anthropic managed). Can a leftover credential interfere?**
It can. An API key, an authentication token, a configuration profile, or Anthropic's federation variables can take precedence over the Google Cloud settings, so leave competing settings unset. Then run `ant auth status` and check that the `Google Cloud` row shows `(active)`. If the settings were given as flags, repeat those flags on the status command.

**What else does `ant auth status` tell me?**
It names the selected credential source, which is an API key environment variable, OAuth sign-in, federation, Google Cloud, or profile. It also prints the active profile, the workspace the active token is scoped to, and the configuration paths:

```text
Active profile:  default
Config dir:      ~/.config/anthropic
Profile config:  ~/.config/anthropic/configs/default.json
Credentials:     ~/.config/anthropic/credentials/default.json
```

Run it when a workload has picked the wrong credential or workspace.